An IT administrator at a tutoring company is asked to prepare the Zoom account before a developer writes a service that hears about lessons starting and ending over one open connection. She wants to know what to configure first.

The Zoom plugin for Claude (`partner-built/zoom-plugin` in the anthropics/knowledge-work-plugins repository) answers this in its guide "Retrieve Meeting Details and Subscribe to Events". Pattern 2, REST API + WebSockets, begins with a one-time setup phase in the Zoom Marketplace portal:

1. Create a Server-to-Server OAuth app, whose credentials the backend exchanges for access tokens.
2. Configure a WebSocket Event Subscription for events such as `meeting.started` and `meeting.ended`.
3. Get the subscription ID.

The developer needs that ID because it goes into the WebSocket URL at runtime. The subscription is account-level, so it delivers events for all meetings in the account.